**Lab: extending the effort loop to average over real traffic**

**Goal.** Tune one route of an application on `claude-opus-5-6` using the Claude Messages API and the Anthropic Python SDK. The method is an effort sweep, which sends the same input at every effort level (the setting for how many tokens Claude spends on a response) and compares tokens and time. Route tuning is one reason to run it, and adopting a new model is the other.

**Why average.** Token use at a fixed level moves from run to run. In Anthropic's three-run example on Claude Opus 5.5, a `high` run used less thinking than any `medium` run, so many prompts and averages give a sounder basis than single results.

**Procedure.** Fill `prompts` with real requests from the route. The basic pattern stays intact: loop over the levels, vary only `output_config`, keep `max_tokens=16000`, and time each call with `time.monotonic()`.

```python
import time
import anthropic

client = anthropic.Anthropic()
prompts = ["first real request", "second real request"]

for effort in ("low", "medium", "high", "xhigh", "max"):
    output = thinking = seconds = 0
    for prompt in prompts:
        started = time.monotonic()
        response = client.messages.create(
            model="claude-opus-5-6",
            max_tokens=16000,
            output_config={"effort": effort},
            messages=[{"role": "user", "content": prompt}],
        )
        seconds += time.monotonic() - started
        details = response.usage.output_tokens_details
        thinking += details.thinking_tokens if details else 0
        output += response.usage.output_tokens
    n = len(prompts)
    print(f"{effort}: {output / n:.0f} output, "
          f"{thinking / n:.0f} thinking, {seconds / n:.1f}s")
```

**Before running.** If you change the model, remove any level that it does not support, since `xhigh` and `max` are not offered everywhere.

**Write-up.** Report the mean output tokens, thinking tokens and seconds per level, and add notes from reading the answers at each one.